**Q: How does S&P Global's funding-digest skill decide which companies are worth querying once their names resolve?**

It reads the `status` field that the tool `get_info_from_identifiers` returns. The funding-digest skill, in the S&P Global plugin of Anthropic's anthropics/financial-services repository, sorts the values three ways:

- `"Operating"` means the company is safe to query for funding rounds.
- `"Operating Subsidiary"` means the company exists but is owned by a parent and will return zero funding rounds. It is not queried for funding, and the digest notes it as context, for example "acquired by [Parent]".
- Any other status, such as closed or inactive, means the company is no longer operating. Historical data may exist, but there is no new activity.